A theater stage manager texts her Claude Code assistant all week and asks her assistant director to try it too. He sends a message and gets silence: no answer, not even a rejection.

That is how the iMessage plugin for Claude Code behaves by default. Its access policy is `allowlist`, since the plugin reads her personal `chat.db`, the Messages database on her Mac. Texts from other senders are dropped silently, with no auto-reply, until she adds the sender's handle. A handle is a phone number or an Apple ID email. In her Claude Code session she runs the command with his handle, in this form:

```
/imessage:access allow +15551234567
```

The number shown is an example. An address in the form `them@icloud.com` is also a valid handle. Her own texts never needed this step, because self-chat bypasses the gate.